A fitness app's coaching-plan agent has its instructions in files named "final," "final2" and "final-really." Nobody on the team is sure which prompt went with which model and tool list last month.

Claude Managed Agents, Anthropic's hosted agent, gives those settings one home, the agent config. It holds four things: the agent's tools, its skills, its model and its system prompt. The agent config is reusable, so it need not be rewritten for each run, and it is versioned, which replaces the team's file-naming scheme.

The sandbox is not part of it. That is defined separately in the environment config, the second configuration a developer supplies. Each run of the coaching-plan agent is a session.